Anyone looking for companies that build on Claude can find a curated selection on claude.com, where Anthropic lists businesses using Claude "to build better, faster, and safer." The entries include Vanta and Uptycs in cybersecurity, Triple Whale in business intelligence, and Trail of Bits in security research on source code. The directory is titled "Powered by Claude."